A nonprofit's operations lead has kept AI costs down by blocking the most capable Claude models for all staff. Grant writers occasionally need more, and she's looking for an alternative to a blanket restriction.

Auto, the model router that Anthropic added to Claude Enterprise in beta on December 14, 2026, can take the place of controls like that. Organizations can use it instead of defaulting everyone to a smaller model or restricting access to frontier models. She should be clear about what it offers, however: Anthropic says Auto isn't designed to cost less than those controls. Its purpose is to direct frontier model spend toward the work that benefits most from it. Auto does this by reading each chat's first message and choosing Claude Haiku 5.5, Sonnet 5.5 or Opus 5.5 to fit the task.